**Agent configuration overrides belong to session creation**

Agent configuration overrides let one Claude Managed Agents session (beta) run with `model`, `system` or `skills` values that differ from those saved on its agent. They are passed when the session is created, and there is no later chance, because a session update cannot reach those three fields. A `model` override does one more job: it sets or clears the `inference_geo` pin, part of the model configuration, for that single session. Apart from such an override, the pin is set when the agent is saved.